**Do list tokens and messages cursors age the same way in the Compliance API local session endpoints? I persist both between runs.**

They differ. A messages page cursor expires 24 hours after the first page of that walk. A list page token older than 24 hours does not get refused: the API still accepts it, but re-evaluates it against the current retention boundary, which means the resumed listing can skip sessions.

The handling ends up identical for both. When a 503 interrupts a walk over local sessions (the ones that run on users' machines) and you come back on a later run, discard the stored value and start that walk again without `page`. Reusing the same `page` value is for backoff retries within the run, such as after a `Try again shortly.` message.